**Command output draws on the same allowance as generated text**

Running `npm audit` happens on the client's side, and so does running grep over `src/`. Once the output is returned to the model, though, it is content the model has never seen, and it gets counted. In Anthropic's example the audit output took 2,800 tokens off the countdown and the grep output took 1,200. An estimate that covers only thinking, tool calls and final text misses these amounts. The countdown belongs to `task_budget`, the Claude API's advisory token allowance for an agentic loop, in beta with header `task-budgets-2026-03-13`.